Every time Kwame tweaks the wording of a skill in his plugin, he raises the version number and reinstalls, assuming that is the only way to see the change. For a solo developer iterating quickly, it is tedious.

His setup makes those steps unnecessary. He added his Claude Code plugin marketplace from a local directory, and the plugin's entry in `marketplace.json` has a relative-path `source`. Under those two conditions, Claude Code reads the plugin's files directly from the directory, for example `my-marketplace/plugins/`.

Kwame can edit the files there and pick up the change in either of two ways: start a new session, or run this inside the current one:

```
/reload-plugins
```

The plugin's `version` can stay as it is. A marketplace hosted in a git repository or at a URL works differently, because its users get a copy in the plugin cache.